**I maintain a client that has to talk to Claude on several clouds. Does the file metadata lookup authenticate the same way everywhere?**

It doesn't. The Get File Metadata endpoint (`GET /v1/files/{file_id}`, in the beta files API reference) has examples for four platforms, and each authenticates its own way. The Claude API at api.anthropic.com takes your API key in `Authorization: Bearer $ANTHROPIC_API_KEY`. Claude Platform on AWS signs the request with SigV4, through curl's `--aws-sigv4` option and AWS credentials. Google Cloud, Anthropic managed, uses a Bearer access token from `gcloud auth application-default print-access-token`. Microsoft Foundry expects the key in an `api-key` header.

Hosts differ per platform too, but all four examples send `anthropic-version: 2026-10-21` and end their URL with `/v1/files/$FILE_ID`.